During a month-long stay abroad with no VPN, a developer of a weather-alert widget notices that her automated code reviews still appear on each new GitHub event. She expected them to lapse, since she can't reach her company's Claude organization from there.

This is a known limit of the Claude Enterprise IP allowlist (beta). A blocked user's cloud scheduled tasks go on starting runs, on schedule or on GitHub events, and no time limit applies. That holds for scheduled tasks in Cowork, scheduled tasks in the unified Claude experience, and Claude Code cloud scheduled tasks.

She also can't open or change them in the Claude apps until she connects through a listed network. If her runs must stop sooner, the organization can take away any custom roles that give her the scheduled tasks permission, or remove her from the organization.